Better auto-complete and better answers about a repository come from keeping the relevant parts of the code base, or a summary of it, in a coding assistant's Claude prompt. Document tools gain in a similar way when a full podcast transcript, a documentation set, a paper, or a book is embedded whole and users put questions to it. Including such complete material, with its images, without raising response latency is a use case for prompt caching on Claude Platform.